Before a Claude agent can look at a beekeeping co-op's hive weights, the CSV must get from the co-op's server to Claude Platform. The developer has begun a helper that reads the whole file into a byte array first.

That helper can go. In the Anthropic Java SDK, `FileUploadParams.builder().file(...)` takes a `java.nio.file.Path` as it is.

```java
import com.anthropic.models.beta.files.FileUploadParams;
import java.nio.file.Path;

var file = client.beta().files().upload(FileUploadParams.builder()
    .file(Path.of("data.csv"))
    .build());
System.out.println("File ID: " + file.id());
```

The call lives under `client.beta().files()` and returns a file object. Its `id()` is the value to keep, because a Claude Managed Agents (beta) session refers to the file by that ID. The co-op passes it as `.fileId(file.id())` on a `BetaManagedAgentsFileResourceParams`, the class that describes a file resource, either when creating a session or when attaching the file to one that is open.